**Post-incident review (teaching case): the first production week of a contract summary service on the Claude API**

This fictional review shows what happens when a team skips the three considerations for deploying Claude legal summarization: liability, document formats and parallel requests.

**Finding 1: part of the intake produced no summaries.** The team had copied Anthropic's legal summarization example, which demonstrates text extraction from PDFs, and had built nothing else. Clients also uploaded Word documents and plain text files. *Action:* list every format the service expects to receive and make the data extraction pipeline convert each one.

**Finding 2: the queue drained too slowly.** The worker sent one request, waited for the reply, then sent the next. A long document with many tokens might need up to a minute before Claude finishes its summary, so a backlog of 600 such contracts could take as long as ten hours in sequence. *Action:* issue calls in parallel, and consult Anthropic's rate limits to learn how many can run at once.

**Finding 3: a client relied on an unreviewed summary.** One summary misstated a renewal date, and the page that displayed it never said how it had been produced. An error of this kind could expose the organization or its clients to legal liability. *Action:* work out the legal implications of summary mistakes, then add a disclaimer or legal notice stating that the text is generated by AI and that legal professionals should review it.

**Order of repairs.** The notice ships first because it affects every summary already on screen. Format conversion follows, and parallel requests come last.